**How to leave the Development Partner Program on a prepaid billing account**

The Development Partner Program lets an organization voluntarily share its Claude Code sessions with Anthropic to improve Anthropic's services, including model training. An organization on prepaid billing that has already joined can withdraw through the Claude Console.

**Who should do this:** an admin whom the organization has authorized to enter into agreements. The program setting applies to all members of the organization, and all of them are informed when the organization enrolls, so this is an organization-level setting.

**Steps:**

1. In your Claude Console account, go to the Data privacy page. If a Data controls page opens instead, scroll down.
2. Locate "Join our Development Partner Program to help improve Claude."
3. Click "Leave."
4. Confirm by clicking "Leave Development Partner Program."

**Before you confirm, consider two consequences.**

First, the Claude Console offers no way back in. It doesn't currently have an option for prepaid accounts to join the program, and once your organization leaves, it can't rejoin from the Claude Console.

Second, leaving doesn't erase what Anthropic has already received. You can end participation at any time, but data that the organization shared earlier is retained for up to two years.